**Q: I heard Anthropic's security engineers resolved some incident problems about three times faster with Claude Code. Is that accurate?**

That matches what Anthropic reported on July 24, 2025, in "How Anthropic teams use Claude Code". During incidents, the Security Engineering team fed Claude Code stack traces and documentation so it could trace control flow through the codebase. Problems that typically took 10-15 minutes of manual scanning were resolved 3x as quickly. The team also had Claude ingest multiple documentation sources and produce markdown runbooks and troubleshooting guides. Those condensed documents became context for debugging real production issues, which Anthropic said was often more efficient than searching through full knowledge bases.